Eun-ji Hashemi is writing a Node.js service that has to connect to her company's analytics database, and she wants the setup code to follow the library's usual conventions. The database is ClickHouse, and the library is its Node.js client, published as `@clickhouse/client`. The ClickHouse Best Practices plugin in Claude's marketplace includes the clickhouse-js-node-coding skill, whose stated purpose is to write idiomatic application code with that client. Its description says to use it whenever a user is *building* against the Node.js client, and among the examples it gives are configuring the client and pinging. Eun-ji's first two tasks, setting the client's options and checking that the server responds, are those examples, so her work falls within what the skill is described for.